**Q: Am I right that the Rivet orchestrator pattern in the Zoom plugin for Claude is only worth it if my app spans several Zoom products?**

No, that is just one of three situations it fits. The Zoom plugin's "Rivet Event-Driven API Orchestrator" guide, which covers building a Node.js backend with Rivet, recommends the pattern when:

- a single service needs both event-driven workflows and API calls;
- you want less custom boilerplate for OAuth and webhooks;
- you are composing several Zoom surfaces, with Team Chat, Meetings, Users, Phone and the Video SDK API given as the examples.

Spanning multiple products is the third case. A service that has to react to Zoom events and also call Zoom's API matches the first, and wanting to cut hand-written OAuth and webhook code matches the second.